**Renaming the package without fixing the number**

A find-and-replace across a requirements file can turn an old pin into a mistake during an upgrade to the `anthropic` Python SDK 1.x:

```
httpx2>=0.27   # wrong: specifier copied from the httpx pin
httpx2>=2.0    # right
```

The number `0.27` belongs to the release history of `httpx`, which its fork does not share. Matching whichever version `anthropic` resolved is also valid, and `pip index versions httpx2` shows what has been released. The floor is 2.0 because that is where the version line of `httpx2` begins.